A frontend contractor working on a Zoom App for a yoga studio asks the backend lead, Farida, to send over the secret used in sign-in so the browser code can hold onto it. Farida wants to explain what the frontend actually receives.

The Zoom plugin's In-Client OAuth example, found in the zoom-apps-sdk skill of Anthropic's knowledge-work-plugins repository, keeps the PKCE code verifier on the server only. The verifier is the random secret from which the challenge is hashed, and the example stores it in the session next to the state:

```javascript
// Store in session (server-side only)
req.session.codeVerifier = verifier;
req.session.state = state;

res.json({ codeChallenge: challenge, state });
```

The `/api/auth/challenge` endpoint returns just `codeChallenge` and `state`. The frontend passes those to `zoomSdk.authorize()`, and the backend reads the verifier from `req.session.codeVerifier` when it exchanges the authorization code with Zoom.